**Mounting `~/.aws` is the only way to get the Anthropic Computer Use Demo onto Bedrock, correct?**

No. Mounting the credentials file with an AWS profile is the suggested option, but the demo's README gives a second one that uses an access key and secret. Three variables carry the credentials: `AWS_ACCESS_KEY_ID`, `AWS_SECRET_ACCESS_KEY` and `AWS_SESSION_TOKEN`. Export them on the host, then pass them to `docker run` alongside `API_PROVIDER=bedrock` and `AWS_REGION=us-west-2`.

```bash
docker run \
    -e API_PROVIDER=bedrock \
    -e AWS_ACCESS_KEY_ID=$AWS_ACCESS_KEY_ID \
    -e AWS_SECRET_ACCESS_KEY=$AWS_SECRET_ACCESS_KEY \
    -e AWS_SESSION_TOKEN=$AWS_SESSION_TOKEN \
    -e AWS_REGION=us-west-2 \
    -v $HOME/.anthropic:/home/computeruse/.anthropic \
    -p 5900:5900 \
    -p 8501:8501 \
    -p 6080:6080 \
    -p 8080:8080 \
    -it ghcr.io/anthropics/anthropic-quickstarts:computer-use-demo-latest
```

This command has no `.aws` mount.